Keeping decks, docs and deliverables on brand without applying guidelines one at a time is something Blank Metal handles through skills, the reusable packages its team builds for Claude. Because brand voice and visual guidelines live in skills, output from Claude Cowork aligns automatically, according to Chief Revenue Officer Elli Rader. She said other internal skills target friction points, and whatever can become a reusable skill is passed around the whole organization. For client presentations, Blank Metal's team additionally produces artifacts, dashboards and HTML-based visualizations.